`settingsDelivery: 'initialize'` was added in version 0.3.345 of the Claude Agent SDK for TypeScript. With this value, the SDK sends inline `settings` and `sandbox` to Claude Code once Claude Code has started, rather than passing them on its command line. It needs Claude Code 2.1.327 or newer. The same release deprecated leaving `settingsDelivery` unset, because a future release defaults to `'initialize'`. An app that runs an older Claude Code must update it or set `'argv'`.

```ts
settingsDelivery: 'initialize' // needs Claude Code 2.1.327 or newer
```